A head of legal operations is updating her team's written contract standards. The entry for liability limits is a single line, and reviewers keep interpreting it differently.

Anthropic's claude-for-legal repository sets out a more detailed structure. Its commercial-legal plugin keeps a team's playbook in a practice profile, and the plugin's vendor-agreement-review skill says that the profile should hold four separate positions on liability caps:

- **Direct cap:** a multiple of fees.
- **Indirect damages:** excluded, capped or uncapped.
- **Carveout list:** what is acceptable above the cap.
- **Cap base:** which definition the team will accept.

Separate positions allow a contract clause to be compared dimension by dimension. If the playbook has only one "standard position" field, the skill tells Claude to note: "Your playbook has a single cap position — consider splitting into direct/indirect/carveouts/base for more precise review."